An architect at a logistics firm doubts that a coding agent can cope with the company's huge shared repository, since earlier tools struggled with its size. She wants evidence from a code base at least as large.

Spotify's Niklas Gustavsson had the same worry. In his Office Hours interview with Boris Cherny, he said he was originally a bit worried about agents in Spotify's monorepos, its very large shared repositories. Prior tools had shown issues with indexing, and the backend is more than 20 million lines of code. Discussing his Claude Code use, without naming a model version at that point, he said it "works amazingly well in those repositories." He attached a condition: Spotify had to iterate on its `CLAUDE.md` files to get Claude to understand the tooling the company uses.